**Coming from systems with server-side sessions: after threshold compaction runs on the Claude Messages API, do I fetch the summary from some stored state later?**

No separate fetch is involved. Threshold compaction, a beta feature that summarizes older context once input tokens reach your trigger, does its work on the server, but the results are returned and round-tripped statelessly through the API response. The summary reaches you in the response to your `/v1/messages` request, as a `compaction` block, and it makes the round trip from there. As for data handling, the feature is eligible for zero data retention (ZDR), with restrictions applying to Covered Models. It is not HIPAA eligible. On the Messages API it requires the beta header `compact-2026-01-12`.